**Decision guide: server-side or client-side fallbacks in the Anthropic PHP SDK**

The Anthropic PHP SDK gained two kinds of fallback in mid-2026, and the API provider determines which one applies.

*Does the provider support server-side fallbacks?* If so, the relevant release is 0.28.0 (2026-06-09). It added support for server-side fallbacks on refusal, together with the models `claude-mythos-5` and `claude-fable-5`. A project that also wants the server-side fallbacks default option needs 0.40.0 (2026-07-24), the release that added it.

*Does the provider lack them?* Version 0.35.0 (2026-07-01) added a client-side fallbacks middleware for exactly this case: API providers that do not support server-side fallbacks. Version 0.40.0 later expanded the client-side fallback credit token types.

*Is the project writing its own middleware?* Middleware is code that the client runs around its requests. Request middleware became part of the PHP client in 0.30.0 (2026-06-18). From 0.35.0, the client could optionally pass middleware the `RequestOptions` of the attempt.

*Does the code branch on why a response stopped?* Version 0.39.0 (2026-07-23) added a new stop reason, `model_context_window_exceeded`. Code that lists the possible stop reasons should include that value.

| Need | Earliest PHP SDK release |
|---|---|
| Server-side fallbacks on refusal | 0.28.0 |
| Request middleware | 0.30.0 |
| Client-side fallbacks middleware | 0.35.0 |
| The attempt's `RequestOptions` in middleware | 0.35.0 |
| `model_context_window_exceeded` stop reason | 0.39.0 |
| Server-side fallbacks default option | 0.40.0 |